A developer who believes Anthropic's directory wrongly refused a plugin version or rejected a plugin submission can contest the outcome from the developer portal (claude.ai/directory/manage). The appeal consists of a reason the decision should change and a written statement, and it gets a case page where replies show. The path begins in **Submissions**: open the plugin there and choose **Appeal this decision**, then fill in the reason and statement and select **Send appeal**.